Slicing from the first `{` to the last `}` seemed a neat shortcut for a birdwatching club's survey tool, which asks Claude Sonnet 5.5 in the prompt for JSON species counts. It breaks on replies like this:

```text
Draft: {"species": "wren", "count": 4}
Rechecking the notes gives the final list:
{"species": "wren", "count": 5}
{"species": "robin", "count": 2}
```

Claude Sonnet 5.5 occasionally writes a draft before its final JSON, and the first-to-last range would include both. The tool should instead try to parse a value at each `{` or `[` in the `text` blocks, continuing from the end of every value that parses.

For a single answer, the last value found is the one to keep. This tool expects several JSON values in a row, one record on each line. It should keep the last run of values separated only by spaces, commas, or line breaks, which here means the final two records.